**Which Claude model and settings does Anthropic's voice assistant example pick when replies have to be quick?**

The Claude Cookbook notebook "Low latency voice assistant with ElevenLabs" uses `claude-haiku-5-5` with effort set to `"low"`, a pairing it chooses for fast, high-quality responses. Effort is passed inside `output_config`, and `max_tokens` is 1000. With the Anthropic Python SDK, the non-streaming call looks like this:

```python
message = anthropic_client.messages.create(
    model="claude-haiku-5-5",
    max_tokens=1000,
    output_config={"effort": "low"},
    messages=[{"role": "user", "content": transcription.text}],
)
```

`anthropic_client` is an `anthropic.Anthropic` instance, and `transcription.text` is what ElevenLabs speech-to-text produced from the user's audio. The notebook keeps the same model and the same `output_config` when it moves to `messages.stream`.